**My MCP client strips the thinking blocks from Claude's reply to keep the history tidy, and it sends each tool result as its own message. Is that fine?**

No, change both habits. An MCP (Model Context Protocol) client that loops over Claude's tool calls has to replay the assistant message exactly as Claude returned it, with the thinking blocks left in. It also has to answer every `tool_use` block from that message (each one is a request to call a tool) inside one user message. The Messages API rejects a conversation in which the `tool_use` blocks and their `tool_result` blocks don't line up.

The TypeScript client in the "Build an MCP client" tutorial pushes `response.content` unchanged as the assistant message, collects one `tool_result` per `tool_use`, matched through `tool_use_id`, and sends them all together.